**Decision Record: Why Quillit Selected Claude**

*Requirement.* Quillit, a product from Civicom, serves market researchers who use qualitative methods to learn the "why's" of business and consumer behavior. It wanted to streamline their whole workflow, which spans pre-research, respondent recruitment, data collection, analysis and reporting, while keeping high data privacy and security standards.

*Client priorities.* Jason Deniega, Quillit's Product Manager, said: "Accuracy and peace of mind around data concerns are top priorities for our clients, and we wanted Quillit to deliver on that promise."

*Decision.* Anthropic's case study reports that Quillit selected Claude after extensive evaluation.

*Reasons given in the case study.*

1. Anthropic's emphasis on data ethics and governance aligned with the strict content analysis requirements of Quillit's clients.
2. Claude's benchmark performance on multi-task learning and its reasoning capabilities proved superior for Quillit's use cases. No model version is named for this evaluation.

*Implementation.* The case study describes the process as straightforward. Deniega said that Quillit was very satisfied both with how Claude performed and with the support it received from its Anthropic account manager.

*Evidence on accuracy.* Deniega reported that Quillit's accuracy rating for citations, meaning references to transcripts and video recordings, stood at around 60-70% before the product used Claude 3.5 Sonnet. Afterward the rating was between 89-98%. He called that precision crucial for clients' confidence in the insights they receive.